# How to Check ASM Output for Nesting Issues with `validate_asm.py`

The instrument-data-to-allotrope skill in the bio-research plugin (repository anthropics/knowledge-work-plugins) deals with mapping instrument data to the Allotrope Simple Model (ASM), a structure that groups fields in nested documents. Its Field Classification Guide warns that "flattening", meaning placing fields directly on a measurement when they should be wrapped, breaks schema compliance and loses semantic context. The `validate_asm.py` script checks for these nesting issues.

**Step 1. Run the validator.** The command given in the guide passes the output file and, with `--reference`, a file named `known_good.json`:

```bash
python scripts/validate_asm.py output.json --reference known_good.json
```

**Step 2. Know what it looks for.** The validator checks for five problems:

- fields incorrectly flattened on measurements
- a missing `sample document` wrapper
- a missing `device control aggregate document` wrapper
- a missing `custom information document` for vendor fields
- liquid handler data with separate transfer types instead of paired records

**Step 3. Correct liquid handler records that are split.** The last check enforces a rule from the guide: ASM output should not use a "transfer type" field. This is the pattern that the guide marks as wrong, with aspirate and dispense recorded as two operations:

```json
[
  {"measurement identifier": "OP_001", "transfer type": "Aspirate", "volume": {"value": 26, "unit": "μL"}},
  {"measurement identifier": "OP_002", "transfer type": "Dispense", "volume": {"value": 26, "unit": "μL"}}
]
```

The correction is to pair the two operations into a single measurement and express the two locations with source and destination fields. The guide's pairing logic matches aspirate and dispense operations by probe number and creates one measurement for each matched pair.